One codebase drives two agents at a property-management firm: both log maintenance tickets through a desktop program, but they run on different Claude models, and only one of those models has preserved thinking. The developer wrote a single helper that deletes old screen captures and plans to use it for both.

With Claude's computer use tool, the right way to shorten a screenshot history depends on the model, so the helper needs a branch:

- **Model with preserved thinking:** use on-demand compaction, a beta feature. Pruning (removing older screenshots) is best avoided here because it invalidates the thinking that comes later in the history, and a request containing those invalid blocks can get a 400 error.
- **Any other model:** prune older screenshots, several at a time.

His delete helper suits the second agent. The first agent should compact instead, before the history reaches the Claude API's limits on image count and request size.